A per-key breakdown can't name every member who used Claude Code with a Claude Console account. Sign-ins that used no API key report `api_key_id` as `null` in the beta Usage and Cost Analytics API, while the others report the ID of the key Claude Code created at sign-in, which is kept in the Claude Code workspace. The member is credited under every sign-in method, so a per-member report groups by `actor`:

```text
GET /v1/organizations/analytics/usage?starting_at=2026-09-01T00:00:00Z&ending_at=2026-10-01T00:00:00Z&group_by[]=actor
```